**Simplifying cost tracking and access control for Claude Code on Bedrock**

Administrators who deploy Claude Code on Amazon Bedrock need to follow what it costs and control who has access. Both tasks become simpler when Claude Code is kept in an AWS account of its own. For that reason, the advice that accompanies the IAM policy setup is to create a dedicated AWS account for Claude Code. This is a recommendation, while the listed prerequisite is an AWS account with Amazon Bedrock access enabled.